**How a program knows it is time to use the shell**

Two signals in a Claude API response tell a program that shell work has been handed to it. The `stop_reason` is `"tool_use"`, and the content includes a `tool_use` block with `name` set to `bash`. The text to execute sits in that block at `input.command`. When a user asks `claude-opus-5-6` for a list of Python files, the input could be:

```json
{"command": "ls *.py"}
```

Responses of this form come from requests that include the bash tool, version `bash_20250124`.